**Before we adopt Field monitor, can someone outline what a finished digest contains? I need to know if it's just a pile of links.**

Links are only one part. The prompt of this Claude Managed Agents quickstart groups findings into themed clusters and asks for three things in each:

- a one-paragraph synthesis;
- the 2-3 strongest sources;
- a "so what" line that says whether the finding changes how a builder should work today or is lab-only.

Apart from the clusters, the digest has a section about people, which the prompt calls the "who to follow" delta. It covers those whose posts drove the most discussion during the lookback window, the period being scanned. The measures named for this are HN points (Hacker News), citations and RT velocity.